**Can Python and TypeScript agents share one Postgres transcript table?**

Only after both sides agree on one schema. The Claude Agent SDK's reference Postgres `SessionStore` adapters, which store session transcripts, do not match across languages. On the TypeScript side, the default table is `claude_session_entries`, a `NULL` subpath is the sentinel for the main transcript, and time is kept as `created_at TIMESTAMPTZ`. On the Python side, an empty-string subpath (`''`) serves as that sentinel and time is an epoch-ms `mtime`, in the `claude_session_store` table used by `PostgresSessionStore`.